**Anthropic support and missing link options in EFS setup**

Anthropic support is the contact when Enterprise Frontier Safeguards (EFS, beta) setup on Claude Platform omits an organization without explanation. The case is specific: the Verification Portal's setup prompts don't offer to link an organization that the company needs, and they give no reason. The gap matters because an organization must be linked to the company in the portal before it can use EFS.